**My Claude conversations haven't hit the context window limit yet. Is compaction only about not running out of room?**

Room is one of two benefits. Compaction on Claude Platform summarizes older context as a conversation approaches the context window limit, and this extends the effective context length for long-running conversations and tasks. The second benefit concerns quality. As a conversation grows, response quality degrades, so it helps to keep the active context small. Compaction does that by swapping older content for a concise summary. With threshold compaction, the automatic variety that is in beta, the summary is written when input tokens reach a token threshold that you set.